# Decision Guide: What to Ask After Claude Draws an Inline Visual

Claude has just built an inline visual, meaning a diagram or interactive explainer placed inside its chat answer. The next move depends on what you still need.

| Your situation | What to do | What Claude does |
|---|---|---|
| One sub-idea is still fuzzy | Click a button at the bottom of the visual | The button sends a follow-up prompt, and a second visual on that narrower question streams in below |
| You wonder whether the idea generalizes | Name one change and ask for a redraw | Keeps the same panels and swaps in the different input |
| You think you understand and want to check | Ask for a quiz | Asks about what the visual shows, using the same panels, and tells you what you got right |
| The visual is cramped | Ask Claude to clean up the formatting | Usually fixes it on the next turn |

**Button or redraw?** A button narrows the question, and the original visual remains in the chat so you can scroll between the two. A redraw keeps the question and alters the input. Rebuilding a planet's orbit visual for a comet with a very eccentric orbit shows which behavior holds and which shifts.

**Redraw or quiz?** In a redraw you watch, while in a quiz you answer. For an orbit explainer, a quiz request could read:

> Quiz me on what this animation shows. Ask me what happens at different points in the orbit and tell me if I've got the trade-off right.